An invoice-parsing service on the Claude API is evaluated with pass/fail accuracy, and the score carries a noise floor (chance movement between runs) of about ±3 points. The developer spots currency-symbol confusion and wants to spend an expensive eval round on it. Among her 100 train cases, the ones she is allowed to read, 2 show the problem.

A quick count answers the question before any run. In eval hill-climbing, a fix can gain at most what the cases showing the targeted behavior currently lose on the metric. Two failing cases in 100 cap the gain at about 2 points, inside her floor, so even a perfect fix would be kept or reverted largely by chance.

Before each round, count the cases showing the behavior, total what it costs the metric, and compare that upper bound with the noise floor. A behavior costing 9 points would justify the round.